**When a home-made name filter rejects good tools**

Callum maintains an internal assistant and wrote his own pattern to screen the names of tools that servers offer. Another team complains that his assistant refuses their tools, even though they followed the protocol's naming rules. The assistant is a Model Context Protocol (MCP) client, the program that connects to MCP servers and uses their tools.

Validating names is allowed: MCP tool names can be validated according to the format given in the MCP specification. The rule that Callum's filter breaks concerns acceptance. If a tool name conforms to the specified format, it should not fail validation by an MCP client.

His fix is to replace the improvised pattern with a check based on the specification's format, so that every conforming name passes. The TypeScript "Build an MCP client" tutorial lists this among its best practices.